Two hostnames, `mcp.eu.stackinternal.com` and `mcp.stackinternal.com`, differ only in the `eu` label, and each belongs to a separate MCP (Model Context Protocol) connection. The address containing `eu` is the one used by Stack Internal MCP EU, while the shorter address is the one used by Stack Internal MCP US. These two connections come together in Stack Internal, the Claude marketplace plugin from Stack Exchange, Inc.